When the authentication headers for Claude Code's OpenTelemetry export have to be produced by a program of yours, point Claude Code at that program in `.claude/settings.json`. You can supply an executable's absolute path, or write a shell command line that includes arguments. Windows users whose path has spaces add quotes around it within the JSON value. This works for exports over `http/json` or `http/protobuf`; `grpc` exports use only static header variables. The setting is `otelHeadersHelper`:

```json
{ "otelHeadersHelper": "/path/to/generate-otel-headers.sh" }
```